Earlier reasoning carries over when a conversation goes from Claude Haiku 5.5 up to Claude Mythos 5.2, Claude Fable 5.2, Claude Sonnet 5.5 or Claude Opus 5.5, and likewise when Claude Haiku 4.5 hands over to Claude Haiku 5.5. It is lost for the request when Claude Haiku 5.5 takes over from Claude Sonnet 5.5 or an Opus 5-series, Fable or Mythos model, or passes to a model unable to read its thinking blocks. Those requests still succeed with a 200 under either `prefix_mismatch_behavior` value, `"error"` or `"drop_block"`. The beta header makes the Claude API label each drop `model_binding_mismatch`.